**Odd one: some Claude models refuse `thinking` type `enabled` natively. What happens if I send it via the OpenAI client, and can I skip the budget there?**

On models that reject `enabled` in the native Claude API, the OpenAI SDK compatibility layer converts `enabled` to adaptive thinking for you. You can't skip the budget: `budget_tokens` is still required on those models, even though it has no effect. The shape remains `{"type": "enabled", "budget_tokens": N}`.

Asking for adaptive thinking directly doesn't work. A request that sets `thinking` to `{"type": "adaptive"}` gets a 400 error from the layer. For Claude 5 and later models and Claude Mythos Preview, the simplest route is omitting `thinking` altogether, because thinking is on by default.